**Missing connector held by a bundle in Claude Tag**

Claude Tag sometimes says it can't reach a service in a Slack channel, and the connector for that service turns out to be held by a bundle, a group of access items applied to chosen places. One way out needs no settings change: do the work in a channel that the connector already covers. To fix the failing channel itself, skip **Assign access** on the connector's page and edit the bundle. The setting to change is the bundle's **Where it applies** list, and the channel needs to be added to it.